**Q: I run experiments for a living and spend half my time watching jobs. What does a researcher's day look like at Jane Street now that they use Claude agents?**

According to Anthropic's case study on the trading firm, Jane Street researchers supervise teams of agents. Those agents analyze code, monitor training runs and process results. Experiments that once needed constant supervision run on their own over a weekend. The case study presents the payoff as higher research throughput, and it cites one researcher who estimates completing about 50% more analysis than a year earlier. For Jane Street, whose edge depends on the quality and speed of its quantitative research, the result is more studies, tested faster.